**Picking the computer use version for Claude Haiku 5.5**

To use computer use with Claude Haiku 5.5, start from where the model is being called. On Amazon Bedrock, the identifier to use is `computer_20251124`. On Google Cloud and on the Claude API, the right choice is the toolset `computer_toolset_20260801`. An integration carried over from Claude Haiku 4.5 needs attention if it still names the older version: Claude Haiku 5.5 answers with a 400 error when a request uses `computer_20250124`.